**Q: We've run Terraform for years and like one apply per stack. On Claude Platform on AWS, can I create a workspace and start using it in the same configuration? And which region does it land in?**

Plan on two configurations. With `platform = "aws"`, the Anthropic Terraform provider's `anthropic_workspace` resource creates the workspace in the region given by the provider block's `aws_region`. Apply it in the first configuration:

```hcl
provider "anthropic" {
  platform       = "aws"
  aws_region     = "us-west-2"
  aws_account_id = "123456789012"
  workspace_id   = "wrkspc_01AbCdEf23GhIj"
}

resource "anthropic_workspace" "research" {
  name = "research"
}
```

Here `workspace_id` names a workspace that already exists, and the new `research` workspace is created in `us-west-2`. To work in the new one, take its ID after the apply and set it as `workspace_id` in the provider block of a second configuration.